A small business owner with a stack of inbound HubSpot leads needs to know which ones deserve a call today and what to say on each. Scoring those leads on engagement signals, company fit and urgency markers, ranking them with talking points, drafting the follow-ups and proposing calendar times is the job of lead-triage. This skill, at version 0.1.1, ships in the small-business plugin in Anthropic's anthropics/knowledge-work-plugins repository on GitHub. Under its rules, nothing is sent or booked until the owner approves.